**Permission policies on custom tools**

A permission policy attached to a custom tool in Claude Managed Agents (beta) is conditional in its effect. Custom tools run in your application, so the policy limits one only if your code acts on the outcome of each call. Your code is the other limit on such a tool. The Managed Agents security settings do not secure custom tools, and the same gap covers your MCP servers and any self-hosted infrastructure.